Whether a domain written with Unicode characters can go in a web tool's domain list depends on which Claude API receives it. The Messages API accepts such an entry, though using one is discouraged. Managed Agents, which offers web domain restrictions in beta, requires every listed domain to be ASCII. That requirement applies to the `allowed_domains` and `blocked_domains` lists on the agent toolset's `web_search` and `web_fetch` entries.